# Worked example: finding incident INC-2023-Q4-011 with BM25

The Claude Academy course "Building with the Claude API" searches one document for the incident ID "INC-2023-Q4-011" in two ways, as part of a retrieval-augmented generation (RAG) pipeline.

**Attempt with semantic search.** Semantic search retrieves text by conceptual similarity. It found the cybersecurity section, where the ID appears, and alongside it a financial analysis section with no mention of the incident.

**Tracing BM25 by hand.** BM25 (Best Match 25) is a lexical algorithm, one that matches exact terms. Take the short query "a INC-2023-Q4-011". Tokenizing splits it into `["a", "INC-2023-Q4-011"]`. BM25 then counts each term across all documents and scores the rarer term higher:

| Term | Possible count across documents | Importance |
|---|---|---|
| a | 5 | low |
| INC-2023-Q4-011 | 1 | high |

In the last step, the documents returned are those with more instances of the higher-weighted terms, which here means instances of the incident ID.

**Attempt with BM25.** Running the question "What happened with INC-2023-Q4-011?" against the course's BM25 store gave three sections, each with a distance value. Software Engineering came first at about 0.27, Cybersecurity Analysis came second at 0.33, and Methodology came last at 0.94.

**Comparing the two.** Both of the top BM25 results actually contain the incident ID, and they carry the smaller distances. The semantic attempt had included a section without the ID, while the BM25 attempt prioritized the sections that hold the rare term.